The `anthropic_beta_deployment` resource of the Anthropic Terraform provider has four required arguments: `agent`, `environment_id`, `initial_events` and `name`. The `agent` argument holds an `agent` object with the agent's `id` and an optional `version`, and that agent must exist and not be archived. `name` is a human-readable name for the deployment. The values below are samples.

```terraform
resource "anthropic_beta_deployment" "example_beta_deployment" {
  agent          = { agent = { id = "agent_011CZkYpogX7uDKUyvBTophP" } }
  environment_id = "env_011CZkZ9X2dpNyB7HsEFoRfW"
  initial_events = [
    {
      user_message = {
        content = [
          {
            text = { text = "Compile yesterday's orders into report.md." }
          },
        ]
      }
    },
  ]
  name = "Daily order report"
}
```